Data from the UAE's EDE, Israel's MoH, Türkiye's TİTCK, the Saudi SFDA, South Africa's SAHPRA, India's CDSCO and Argentina's ANMAT can be searched in English translation, according to one Claude Marketplace listing. The listing gives these databases as an addition for Enterprise accounts. The plugin in question is Rhizome AI, which answers questions about health authorities.